**Q: Want PR updates from Claude Tag in Slack, but not a ping for every green build. Possible?**

Yes. Word the subscription so that it asks for a post on each event but a tag only on failure:

```text
@Claude subscribe to PR #519 in acme/data-pipeline. When CI finishes or a review arrives, post here, and tag me if anything failed.
```

Claude follows the GitHub pull request and posts in the thread when CI finishes or a review comes in. Since the prompt requests a tag only when something failed, passing runs show up in the thread without notifying you. Claude can tell passes from failures because it reads the pull request's workflow runs and logs.